**What `amount` accepts and rejects**

`amount` gives the size of a Claude Managed Agents (beta) session budget, within `max_list_cost`. It must be a whole number of US cents, written as a string, greater than zero and free of leading zeros. A decimal form such as `"25.00"` is rejected; $25 is written `"2500"`. The field is a string and not a number so that float rounding is never applied to the cap.